Changing a managed agent defined with the `ant` CLI takes two steps: edit the file that declares it and rerun `ant apply`. The result is a new version of the existing agent. That continuity depends on a lockfile mapping each file to the resource it produced, named `claude-lock.json`. For your own project, the self-hosted Docker demo README in Anthropic's claude-quickstarts says to commit it; claude-quickstarts itself leaves it ignored because each person trying the demo creates separate resources.